**My computer use agent adds just one screenshot per step, so surely the 20-image rule doesn't apply to it?**

It can apply. A Claude API request with more than 20 images gets a stricter per-image dimension limit, and every `image` block in the request counts toward that 20. The tally includes images from earlier conversation turns that you resend, and images nested inside `tool_result` content, such as screenshots returned to the computer use tool. An agent that resends its history can therefore pass 20 while adding a single screenshot each step.

On Amazon Bedrock and Claude Models on Google Cloud (Google managed), document blocks such as PDFs count too. Keeping both dimensions of each image at 3,000 px or less stays under the stricter limit on all platforms.